A service desk lead sees her best technicians spend afternoons writing up documents, drafting announcements and hunting through policies. She wants a clear way to explain to leadership why this matters.

Jamf started its AI program from the same problem, as Anthropic's case study describes. Skilled employees were spending significant hours on documentation, communications drafting, information synthesis and policy navigation, which left less time for analytical depth and creative judgment. Jamf's leadership wanted a deliberate, governed program from day one instead of adoption that happened organically and inconsistently across departments. Melissa Dunham, Senior Director of Information Technology at Jamf, said the program was built around one central question: "What would our employees work on if the routine took care of itself?" Jamf went on to roll out Claude Enterprise company-wide.